**Odd one: Claude refused, my recovery code sent zero retries and raised nothing. Bug?**

Probably not. Check whether the refusal lacked a `fallback_credit_token` and also contained `server_tool_use` or `mcp_tool_use` blocks. In Anthropic's recovery pattern for fallback credit (beta, header `fallback-credit-2026-07-01`), that combination leaves nothing to try. Two of the three retries, continuing the partial response and resending the original request, need the token. The third sends no token and is dropped once server tools have run, since it would run them again. The list of attempts ends up empty, the Python loop body never executes, and no exception occurs. The refused response remains the result, so `response.stop_details.type` is still `"refusal"` when your code continues.